**Q: Shoppers say things like "the third one down on the left." How would an agent even know what that refers to?**

It can read the layout from its own history. Anthropic's guide to effective commerce agents (September 2026) recommends making each UI component a tool, and notes that these presentation tools give the agent a record of what's on screen. When a customer says "the first hotel" or "the third one down on the left," the layout is in the messages array, in the arguments of the last presentation call.

One condition applies: the arguments must reflect the rendered layout. Structure them the way the UI is structured, as ordered rows and carousels, rather than as a flat list that the client rearranges.